**Q: Some of my users see the virtual background option grayed out, or not at all, in our Zoom Meeting SDK web app. Can I detect that in code?**

You can. The troubleshooting guide in the Zoom plugin from Anthropic's knowledge-work-plugins repository lists three causes for a missing or grayed-out virtual background in the Zoom Meeting SDK for Web: `SharedArrayBuffer` is unavailable, the browser is unsupported (Safari, iOS, Android), or the hardware has limitations. Check support first with `ZoomMtg.isSupportVirtualBackground()`. In its `success` callback, `data.result.isSupport` tells you whether the feature works, and `data.result.reason` gives the reason when it does not.

```javascript
// Check support first
ZoomMtg.isSupportVirtualBackground({
  success: (data) => {
    if (data.result.isSupport) {
      // VB supported
    } else {
      console.log('VB not supported:', data.result.reason);
    }
  }
});
```